# Code Review Questions for Zoom Breakout-Room Features

These questions are for reviewing code that splits a Zoom meeting into breakout rooms, the smaller groups a host can create. The answers follow the breakout-rooms reference in the Zoom plugin for Claude, part of its meeting-sdk skill in anthropics/knowledge-work-plugins.

**Does the code expect native breakout rooms from the Video SDK?**
The reference states that the Zoom Video SDK has none. Video SDK apps use "Subsessions": the developer sets up separate Video SDK sessions, transfers participants among them in code, and writes the room management logic. The remaining questions concern the Web SDK's `ZoomMtg.BreakoutRoom` calls.

**Does it find out where a user is before assigning a room?**
The recommended check is `ZoomMtg.BreakoutRoom.getUserStatus`, called with the `userId`. The success callback takes `attendeeStatus` from `response.result`. When that value is 3, labeled IN_BO, the user already occupies a breakout room, and the code should move the user instead of assigning them.

**Does the error handler tell failures apart?**
The reference's pattern first switches on `error.method`, the name of the call that failed. Within each case it tests `error.errorMessage` with `includes()`, and the result decides which message the user sees.

**Do the messages match the causes?**
The example handler, `handleBreakoutError`, recognizes two combinations:

| `error.method` | Phrase in `error.errorMessage` | Alert shown |
|---|---|---|
| `createBreakoutRoom` | `not support` | Breakout rooms not enabled for this meeting |
| `assignUserToBreakoutRoom` | `not host` | Only host/co-host can assign participants |

The first row treats the failure as a meeting without breakout rooms enabled. The second treats it as an assignment attempted by someone who is neither host nor co-host.